**Where do the "extra" project messages go when I remove the `project_id` filter?**

*Same user, same day, List User Activity. With the filter her chat `message_count` is larger. Drop the filter and some messages seem to vanish. Bug?*

They haven't vanished; they are counted in another field. In an unfiltered response from this Claude Enterprise Analytics API endpoint, some of those messages land here:

```
chat_cowork_unified_metrics.sessions.message_count
```

Anthropic described this alongside the project activity fix scheduled for November 24, 2026, which was to count most project chat messages previously left out, for data from November 20, 2026 (UTC) onward. With that fix, the filtered chat `message_count` could include messages that the unfiltered view counts under `sessions`. A user's chat `message_count` being higher with the `project_id` filter than without it is expected.